Two processes can update the same Claude Managed Agents (beta) agent concurrently, get no error, and find that only the last write to a shared field or `metadata` key survived. Heavy simultaneous writing to one agent may produce a 429 error on some requests. The silent last-write-wins outcome belongs to unconditional updates, which are the ones sent without the optional `version` field.